**Batch processing, programmatic tool calling and the Files API: retention periods**

Batch processing, programmatic tool calling and the Files API all keep data, and none of these Claude API features is eligible for zero data retention (Legacy ZDR or the beta Enterprise Frontier Safeguards ZDR) or HIPAA readiness.

| Feature | Endpoint | Retention |
| :--- | :--- | :--- |
| Batch processing | `/v1/messages/batches` | 29 days; async storage is required |
| Programmatic tool calling | `/v1/messages` with `code_execution` tool | Up to 30 days; built on code execution containers |
| Files API | `/v1/files` | Until a file is explicitly deleted or reaches its configured expiration |